**Skill sharing**

Skill sharing is a setting in Organization settings > Plugins & skills > Policy for Claude Team and Enterprise organizations. It controls whether members can share skills and plugins they made with specific people in the organization, with no Owner involved in each share. In layouts where Policy is its own page in Organization settings, the switch is named Members can share plugins with each other. On Enterprise, a member with custom roles also needs the capability Share skills and plugins with org members.